Anthropic's Code Modernization Playbook lists three results in its trading system sample scenario, in which a financial services firm used Claude Code to decompose a monolith into microservices. The decomposition enabled independent deployment of services, automatic scaling based on load patterns, and fault isolation. The playbook describes that isolation concretely: settlement failures don't impact order placement.